**I handle budgets, not code. How is Claude Security billed, and how do I keep it from surprising us?**

Scans are charged at direct token cost, meaning you pay for the tokens used, and there is no extra platform fee. If your Claude Enterprise plan has Standard and Premium seats, turn on usage credits before you start. The bill grows with two things: how large your repositories are and how often they change. Set spend limits that match the usage you expect. Once Claude Security has been enabled, you can also give the feature a spend limit of its own. Claude Security is in beta and available to Claude Enterprise accounts.